Version 4 support for streaming thinking summaries, the Claude API feature that displays a summary of Claude's thinking and then the answer, spans six model IDs. Four are Opus models: `claude-opus-4-8`, `claude-opus-4-7`, `claude-opus-4-6` and `claude-opus-4-5-20251101`. The remaining two are the Sonnet model `claude-sonnet-4-6` and the Haiku model `claude-haiku-4-5-20251001`. Supported version 5 models exist as well and are separate from this group.